A math tutoring chat moved from Claude Opus 5.5 to Claude Fable 5.2 with its system prompt unchanged. Teachers report that when the tutor slips in one answer, it seldom mentions the slip when the student asks a follow-up.

A likely suspect is a pair of sentences that the Prompting Claude Opus 5.5 guide offers for chat system prompts, the "treat that answer as done" lines. They instruct the model to regard an earlier answer as finished and to direct its thinking at the new message.

Anthropic tested those instructions on Claude Fable 5.2 at `high` effort, the model's default on the Claude API, and saw two effects. Claude Fable 5.2 thought less on follow-up questions, and it became far less likely to flag mistakes in its previous answers. Since a tutor should keep rechecking its earlier work, the developer removes both sentences for new conversations.